Omar organizes online workshops for new managers. He wants to split attendees into small groups, play a short training clip, let people invite a colleague with a link and gather opinions at the end. His developer checks whether those extras cost more in the ready-made Zoom interface.

They don't require a paid plan. The Zoom plugin's reference in Anthropic's knowledge-work-plugins repository lists these further components of the Zoom Video SDK UI Toolkit, Zoom's pre-built video chat UI, as needing no paid plan: `invite` for inviting via link, `theme` for theme color selection, `feedback` for a session feedback form, `troubleshoot` for Zoom Probe SDK troubleshooting, `subsession` for the breakout rooms button and `playback` for media file playback.

Each is toggled as a key in the config's `featuresOptions` object. Omar's four wishes map to `subsession`, `playback`, `invite` and `feedback`.